**Q: I've read RFC 8252, and it discourages `localhost` redirect URIs. So my authorization server for a Claude connector should accept only loopback IPs and reject `http://localhost/…`, correct?**

Your reading of the RFC is right, but rejecting it is the wrong move here. RFC 8252 section 8.3 does discourage `localhost`. Claude Code, however, declares `localhost` in its Client ID Metadata Document (CIMD), the document your server fetches from the client's `client_id` URL to read its registered `redirect_uris`. Accept it for compatibility. Treat `http://localhost/…` the same way as `http://127.0.0.1/…` and `http://[::1]/…`: compare the requested `redirect_uri` against the document with the port ignored. The port has to be ignored because Claude Code is a native client that binds an ephemeral port at runtime.